**Q: Approving a member's spend limit increase through the Claude Admin API gave me a 403. Does this endpoint have its own error codes?**

Yes, it has one: `sandbox_egress_restricted`, which is returned with HTTP status 403. That code is the only endpoint-specific error for Approve Spend Limit Increase Request, the call at POST `/v1/organizations/spend_limit_increase_requests/{spend_limit_increase_request_id}/approve` that approves a pending request and writes a new per-user spend limit for the requester.

To see whether your 403 is this error, read `error.details.error_code` in the response body and compare it with `sandbox_egress_restricted`. The endpoint can also return the Claude API's general HTTP errors, so check the code itself before you decide which failure you have.